**Q: We're a small company with no lawyer on hand, and the board-minutes skill asks about attorney review before adoption. Does it say where to find one, or is it all US-focused?**

It covers several jurisdictions. For a non-lawyer who needs an attorney, solicitor, barrister or other authorised legal professional, the board-minutes skill in the corporate-legal plugin of Anthropic's claude-for-legal repository says to contact the professional regulator for a referral service. It names these bodies:

- **US:** the state bar
- **England & Wales:** the SRA or the Bar Standards Board
- **Scotland, Northern Ireland, Ireland, Canada and Australia:** the Law Society

Users elsewhere are pointed to their own jurisdiction's equivalent. This guidance appears in Step 4.5, the gate that applies before minutes are adopted as final.